**Q: Which optimisation methods does Pyvar Portfolio Analytics support? Any performance measures?**

Pyvar Portfolio Analytics, a plugin in the Claude marketplace, names three approaches to portfolio optimisation: Markowitz, Black-Litterman and risk parity. The listing's short description abbreviates Black-Litterman as BL, writing the three as "Markowitz/BL/risk-parity". For performance and risk measures, the plugin's functions cover Sharpe, Sortino and drawdown. These are part of a set of 50 portfolio-analytics functions, which the plugin's skill, `pyvar-portfolio-analytics`, runs on the live pyvar.com API.